Kwame, a backend developer, lets Claude Code change files without asking each time, yet he keeps getting approval prompts for ordinary file commands that merely begin with a locale setting or a time limit.

He is using Accept Edits mode, and Claude Code 2.1.97 and 2.1.98 improved it to auto-approve filesystem commands prefixed with safe environment variables or process wrappers. The changelog gives two examples:

```bash
LANG=C rm foo
timeout 5 mkdir out
```

In the first, `LANG=C` is an environment variable placed before `rm`. In the second, `timeout 5` is a process wrapper around `mkdir`. The auto-approval covers prefixes that are safe ones. Version 2.1.97 also changed two other modes: auto mode and bypass-permissions mode now auto-approve sandbox network access prompts.